Opening the Claude Console from Google Cloud is what `roles/claude.admin` allows, and an applicant on Claude Models on Google Cloud (Anthropic managed) must hold it on the applying organization's project. An applicant on Claude Platform on AWS picks the Admin role when signing in from the AWS Console. Either one must also be Organization Admin in every Claude organization the company previously linked in the Verification Portal. These roles are the prerequisites for applying for Enterprise Frontier Safeguards, which is in beta.